Feature and model parity, meaning the same capabilities and the same models in both offerings, is a goal Anthropic said it intends to reach over time for its two hosting options in Microsoft's Foundry platform. The two it wants to bring level are the hosted on Azure offering and the Anthropic-hosted offering of Claude in Microsoft Foundry.